Adding the date to a token's name is how an Owner keeps names distinct when creating connect tokens for an MCP tunnel in Claude Enterprise, since each token needs its own name. If you operate the tunnel, ask an Owner or Primary Owner to create the token. They go to https://claude.ai/admin-settings/tunnels, which is **Organization settings > Tunnels** in claude.ai, open the tunnel's page, and use the section named **Connect tokens**.